Improved performance and capabilities were the reasons Anthropic gave when it pointed developers toward Claude Sonnet 4.5 (`claude-sonnet-4-5-20250929`). The advice was meant for anyone whose Claude API requests still named `claude-3-5-sonnet-20241022` or `claude-3-5-sonnet-20240620`, since both IDs were due to retire on October 28, 2025. Those two IDs were the Claude Sonnet 3.5 models, and the recommendation came with their deprecation notice of August 13, 2025.